A presentation specialist is fixing a deck with two complaints against it: pale text that is hard to read, and a sources line that runs off the side of the slide.

Both fall under the MUST requirements of the pitch-deck skill in Anthropic's financial-services GitHub repository, part of the Pitch Agent plugin. For text readability, all text needs sufficient contrast with its background. The skill's examples are white or light text on dark blue, dark green or black, and black or dark text on white, light gray or light yellow.

For content boundaries, everything must stay within the slide edges, and the skill gives a footnote box width for each format: about 32.5cm on a 16:9 slide and about 24cm on a 4:3 slide. If her deck is 4:3, a footnote box near 24cm wide is the target.